Paying $4.11 USD per attempt bought a 91.1% solve rate at `xhigh` effort, while $0.35 USD bought 74.8% at `low`, on Anthropic's 370-task internal agentic-coding benchmark. Between those two ends, `high` solved 88.4% of attempts for $1.38 USD each, and `medium` solved 86.6% for $0.84 USD each. All four results belong to Claude Opus 5.5 working without an advisor, and `medium` is that model's default effort level.